Claude Fable 5.2, Claude Opus 5.6, Claude Sonnet 5.6 and Claude Haiku 5.5 make up the current lineup against which the legacy Claude Fable 5.1 is compared. All five models have a 1M-token context window and a 128K-token max output on the synchronous Messages API. Base prices per million tokens differ:

| Model | Input / output |
| :-- | :-- |
| Claude Fable 5.2 | $8 / $40 |
| Claude Opus 5.6 | $4 / $20 |
| Claude Sonnet 5.6 | $2 / $10 |
| Claude Haiku 5.5 | From $0.10 / $0.50 |